Not eligible for HIPAA, and eligible with qualifications for zero data retention (ZDR): that is the standing of Claude Messages API requests that use the `diagnostics` object to explain prompt cache misses. The ZDR status reads "Eligible (qualified)" and carries restrictions for Covered Models. The feature these statuses describe is cache diagnostics, which compares a request with the previous one to find where the prompt prefix diverged.